A graduate student in chemistry is reading up on a company before deciding anything. He wants the current price, a chart and recent news, and he would like to keep an eye on it afterwards without checking by hand every day.

As a Scalable Capital customer, he can use the Scalable Capital plugin for Claude, which is meant in part for researching securities. Its securities and market-watching tools include `get_security_quote`, `get_security_chart` and `get_security_news` for looking a security up, and `add_watchlist_item` and `create_price_alert` for following it. He adds the plugin from the Claude marketplace on claude.com and authorises the link to his Scalable account. None of this amounts to a recommendation from Scalable Capital, which according to the listing does not provide investment advice.